# Troubleshooting: Create Workspace rejects my External Storage

**Applies to:** the Claude API's Create Workspace endpoint, `POST /v1/organizations/workspaces`, when the request names External Storage (your organization's own storage) in `inference_data_privacy`. That field needs `efs-2026-10-01` in the `anthropic-beta` header.

**Symptom:** the call returns HTTP 400. Look up the value of `error.details.error_code` below. Each of these four codes points to a different place for the next step.

### `external_storage_not_available`
*Cause:* this Workspace can't use External Storage, so `internal` is the only storage value the endpoint will accept.
*Next step:* read the error's `message` for the reason, and use `internal`.

### `storage_not_attachable`
*Cause:* the particular External Storage you named can't be attached to one particular setting.
*Next step:* check `field`, which names that setting, and then `message`, which gives the reason.

### `storage_verification_failed`
*Cause:* the External Storage didn't pass verification. The request changed nothing.
*Next step:* work through `failed_checks`, the list of what needs fixing.

### `storage_capacity_reached`
*Cause:* Anthropic currently has no room for this External Storage.
*Next step:* contact your Anthropic account team.

**Telling the first two apart:** `external_storage_not_available` concerns the Workspace as a whole and leaves only `internal`. `storage_not_attachable` is narrower, because it concerns one storage and the one setting that `field` identifies.